**View effective role**

"View effective role" shows the combined result of custom roles for a member or group on a Claude Enterprise plan: every capability, admin permission, and connector, along with the role that grants each one. Go to Organization settings > Members or Organization settings > Groups, open the "⋮" menu on the right side of the row, and select it. For members, the option appears only when their role is "Custom" and at least one custom role is assigned through a group.